`$.tool.call` fires the `tool.call` event in a Claude Code mod test run with `claude plugin test`. It takes one object holding the tool's name in `tool` and the tool's arguments as fields beside it. Pair it with a `tool.call` stub, a hook registered through `on` that answers for Claude Code and returns an object with a `result` field.

```typescript
on('tool.call', () => ({ result: 'ok' }))
await $.tool.call({ tool: 'Bash', command: 'ls' })
```